**Why does my session say `running` when no thread is doing anything?**

*I'm watching a Claude Managed Agents session during a workflow run. No thread is active, yet the status hasn't changed. Is it stuck?*

That status is expected. In Claude Managed Agents (beta), a workflow run is the server's background execution of a workflow, a program that the agent writes to run many agents in session threads. As long as a run is running, the session normally stays `running`, including stretches when none of its threads is working.

The session moves to `idle` with the stop reason `requires_action` when two things hold together: no thread is working, and a thread is waiting on your client. A quiet moment among the threads doesn't make it go idle.